After adding a small command-line utility to his Claude plugin, a platform engineer heard from a finance colleague that the plugin would no longer install in claude.ai at all. An earlier release that added a theme had caused no such trouble.

The difference lies in how each component is treated outside Claude Code. Executables in a top-level `bin/` directory load in Claude Code, but a plugin containing them can't be installed in chat or in Cowork (tasks in the Claude desktop app). Those surfaces refuse the whole plugin.

LSP servers, output styles, themes, and `settings` also load only in Claude Code, yet chat and Cowork merely ignore them, skipping the component without rejecting the plugin. To serve his colleague, the engineer needs a plugin with no executables in a top-level `bin/` directory. The theme can stay.